The `group_by[]` parameter changes what a row of `BetaAnalyticsPluginActivity` means in the Claude platform's beta organization Analytics API. With `user_id`, `rbac_group_id` or `product`, each row becomes one (plugin, user), (plugin, group) or (plugin, product) cut. The flat `user_id`, `rbac_group_id` and `product` keys carry the cut, and the counts are scoped to it. On this endpoint the only products are `cowork`, `claude_code` and `chat_cowork_unified`.

```
group_by[]=user_id
group_by[]=rbac_group_id
group_by[]=product
```